An operations engineer at a weather-data company inherits a Terraform pipeline. One job exports a token as `ANTHROPIC_AUTH_TOKEN`, another uses no profile file at all, and he can't tell which resources either job may manage on the Claude API.

The Anthropic Terraform provider's rules are stated for four kinds of credential: federation profile, login, workspace-scoped Developer API key and Admin API key. Tokens map onto those kinds in two ways.

When a token comes from the federation environment variables, it counts as a federation profile. That job needs a rule with `workspace:developer` for Claude Managed Agents resources, or a rule with `org:admin` for organization resources.

When a token is placed in `ANTHROPIC_AUTH_TOKEN` or in the provider block's `auth_token`, it counts as the credential that it came from. He has to trace its origin: a token from a login follows the login rules.